Six of the seven IAM roles in Enterprise Frontier Safeguards (beta) customer-owned storage on Amazon S3 hold some permission on the bucket's KMS key, and one holds none. Anthropic uses that one role to list the `media/` prefix and to delete object versions beneath it permanently, with no other action allowed. Its name follows the pattern `anthropic-efs-<RoleDigest>-<ending>`, where `RoleDigest` is a 20-character value specific to the setup, and its ending is `media-erasure`.